KPMG's work with AI has moved through three phases, as KPMG US Vice Chair Todd Lohr described it in November 2026. Ten years earlier, the firm focused on predictive analytics, machine learning, and very bespoke applications of large language models (LLMs) for clients. The last three years were marked by bringing general intelligence to both clients and the KPMG workforce. Lohr said KPMG was now at another pivot point, with a strategy of embedding its industry and domain knowledge, such as tax and legal, into AI platforms and products.